**Q: When the session-report skill finishes, I expect Claude will have built the sorting controls and will open the report in my browser. Is that what happens?**

Neither is part of its instructions. In Anthropic's session-report skill for Claude Code, the bundled HTML template supplies the interactivity: sorting, expand/collapse and block-character bars. The skill describes Claude's job as "data + narrative, not markup." It asks for terse, specific commentary that references actual project names, numbers and timestamps from the analyzer's JSON. In the final step, Claude is told to report the saved file path to the user, and not to open or render the file.